**Q: My RAG answers tend to be shorter than my reference answers. I assume the grader in the Claude Cookbook RAG guide fails anything that drops a detail?**

It doesn't. The LLM judge in the July 2024 Claude Cookbook guide "Retrieval augmented generation" grades on substance. A more concise Generated Answer is marked correct when it has the same essential information as the Correct Answer, contradicts nothing and omits nothing critical.

In the recorded run, with Claude 3.5 Sonnet judging, one answer named both ways of specifying an API key: the `ANTHROPIC_API_KEY` environment variable and passing the key when initializing the client. It left out that the variable is used "by default". The judge called that detail supplementary and marked the answer correct. A different answer that missed one of two key methods was marked incorrect.